**Q: Non-negotiable charts in initiating-coverage Task 4?**

There are four. Task 4 (Chart Generation) of the initiating-coverage skill, in the equity-research plugin of Anthropic's anthropics/financial-services repository, marks them as mandatory and says they must be present. Each has a specified chart type:

1. chart_03, Revenue by Product/Segment, is a stacked area chart.
2. chart_04, Revenue by Geography, is a stacked bar chart.
3. chart_28, DCF (discounted cash flow) Sensitivity Analysis, is a 2-way heatmap.
4. chart_32, Valuation Football Field, is a horizontal bar chart built from the valuation ranges.

All four are also members of the set of 25 required charts.